**Q: Headers for the Compliance API file metadata call? Is `x-api-key` mandatory?**

No, `x-api-key` is optional. The Claude Compliance API endpoint `GET /v1/compliance/apps/chats/files/{claude_file_id}`, which returns metadata for a file referenced in chat messages, takes two header parameters, both strings:

- `anthropic-version`
- `x-api-key`, which is optional

A request can leave out `x-api-key` and pass the compliance key as a bearer token in an `Authorization` header, alongside the version header:

```bash
curl https://api.anthropic.com/v1/compliance/apps/chats/files/$CLAUDE_FILE_ID \
    -H 'anthropic-version: 2026-10-21' \
    -H "Authorization: Bearer $ANTHROPIC_COMPLIANCE_API_KEY"
```

In this call the version value is `2026-10-21`, and the key comes from the `ANTHROPIC_COMPLIANCE_API_KEY` environment variable.